**Why a 1M-token window does not remove the need for context management**

An agent on the Claude API accumulates tool results, its own reasoning and user messages in its context window. A larger window changes what happens as that material grows, but the growth still has a price.

On a model with a 1M-token window, a long-running agent without context management is not rejected at 200K tokens and keeps working. What sets in instead is context rot: as the token count rises, the model recalls information from its context less accurately. A document read on an early turn is technically still present, yet it lies beneath everything read since. The agent finishes, and the quality of its final synthesis rests on that weakened recall.

Latency is the second cost. Prefill, the processing of the context on each turn, takes longer as the context lengthens. Each turn pays for the full context, however little of it is still useful.

The Claude Cookbook's baseline research-agent run (March 20, 2026) traced this degradation and the hard stop on earlier 200K-token models to a single cause. Hundreds of thousands of tokens of file content filled the window, most of it already processed and noted. A 200K window exposes the problem as a rejected request, and a 1M window exposes it as fading recall.

Three techniques answer both cases by keeping the working set small. Tool-result clearing drops old results that can be fetched again. Memory has the agent write notes to persistent external storage. Compaction takes a conversation nearing the window limit, summarizes its contents and reinitiates with that summary, a high-fidelity distillation that lets the agent carry on with minimal performance degradation. With the window kept from filling, 200K models do not stop mid-task and 1M models do not degrade.